Felix runs social media for a bakery and likes lively folder names. He renamed a folder connected to his Claude cloud session to "Spring campaign 🌷", and Claude lost access. Claude Desktop on his Mac, running macOS 14, never asked whether to keep the folder connected.

The emoji is the cause. Claude Desktop asks about a renamed or moved folder only when it can tell the folder is the same one and can show both locations in full. It doesn't ask if the old or new location is very long, or has symbols, emoji, or many spaces in it.

Other setups block the question as well: a folder connected through a symbolic link (a file system pointer to a folder elsewhere), or one moved into a protected folder or a folder the organization doesn't allow. Felix gets access back by connecting the folder to the session from its new location.